**How to encode browser use model support as a Python lookup**

An application that offers Claude's browser use tool (the `browser_toolset_20260801` client toolset, which lets Claude operate a browser you run) on several clouds can check each platform and model pair before it builds a Messages API request. This plain Python table uses display names, not API model IDs.

```python
FOUNDRY_AZURE = {
    "Claude Opus 5.5", "Claude Opus 5", "Claude Opus 4.8",
    "Claude Sonnet 5.6", "Claude Sonnet 5.5", "Claude Sonnet 5",
    "Claude Haiku 5.5",
}
PLATFORM_ON_AWS = FOUNDRY_AZURE | {
    "Claude Opus 5.6",
    "Claude Fable 5.2", "Claude Fable 5.1", "Claude Fable 5",
}
BEDROCK_RUNTIME = PLATFORM_ON_AWS | {
    "Claude Mythos 5.2", "Claude Mythos 5.1",
}

assert len(FOUNDRY_AZURE) == 7
assert len(PLATFORM_ON_AWS) == 11
assert len(BEDROCK_RUNTIME) == 13
assert "Claude Mythos 5" not in BEDROCK_RUNTIME
```

1. Begin with Microsoft Foundry (hosted on Azure). It lists seven models for browser use, drawn only from the Opus, Sonnet, and Haiku families.
2. Extend that set for Claude Platform on AWS. Claude Opus 5.6 and the three Claude Fable versions bring the total to 11.
3. Add two Claude Mythos versions for Amazon Bedrock (bedrock-runtime), which lists 13 models. Removing those two entries returns the Claude Platform on AWS list exactly.
4. Keep the final assertion. Of these three platforms, bedrock-runtime alone carries Mythos models for browser use, and it carries only Claude Mythos 5.2 and Claude Mythos 5.1. Someone who fills in the family by pattern might add Claude Mythos 5, which bedrock-runtime does not list.

Don't reuse these sets for similarly named platforms. Amazon Bedrock without the bedrock-runtime label and Microsoft Foundry (hosted on Anthropic) each need a separate entry.